**Q: Reviewing a pull request for our `bedrock-runtime` integration. One file calls `::fromEnvironment()` and another calls `::withCredentials()` on the Bedrock class. Is one of them a mistake?**

Neither is. The Anthropic PHP SDK gives `Anthropic\Bedrock\Client` two static constructors, `::fromEnvironment()` and `::withCredentials()`, and you can create the client with either. That class is the right one for Claude on Amazon Bedrock (`bedrock-runtime`), meaning the `InvokeModel` API.

What deserves a check in review is the class itself. The SDK has a second Bedrock class, `Anthropic\Bedrock\MantleClient`, which targets Amazon Bedrock (`bedrock-mantle`) and is built with `new MantleClient(awsRegion: ...)`. As long as both files use `Anthropic\Bedrock\Client` and your integration is `bedrock-runtime`, both constructor calls are supported ways to create it.